Obinna leads a small team building a study companion on the Claude API. He wants the agent to keep notes on each course between sessions, and he wants last semester's notes discarded when a new term starts. He is unsure who holds the notes.

The memory tool (`memory_20250818`, no beta header) puts that in his hands. The model requests note operations as tool calls, but the developer implements the storage backend and therefore controls what is stored and for how long. Discarding old notes at term's end is a decision for his own backend.

His client has to implement six commands:

- `view`
- `create`
- `str_replace`
- `insert`
- `delete`
- `rename`

A file-backed handler is one workable design; the Claude Cookbook context engineering notebook of March 20, 2026 teaches how to implement one that the model drives itself.